An unfamiliar insect, plant or object can be easier to identify when visual matches are on screen. The same holds for previewing a dish ahead of cooking it, viewing photos of a product before deciding on it, or placing look-alike items next to each other for comparison. Claude handles these requests in a chat through image results, a built-in part of web search that needs no extra setting. Web search has to be enabled and the model must support it, as Fable 5.1 and Haiku 5.5 do.